Compliance and quality teams should be able to sign off on an AI pilot before its first user logs in, and that requires written access controls, review requirements and escalation paths. Showing improvement later likewise depends on early work: a baseline, plus agreed measures of adoption, efficiency, quality and satisfaction to follow each week. Anthropic assigns both jobs to Days 1–30 of the 90-day roadmap in its Enterprise AI Transformation Guide for Life Sciences.